**If our SDK calls stay in `client.beta.skills`, deletes keep the old protective behavior, right? Only `client.skills` wipes versions?**

No. Once your Claude Skills API requests stop sending the `skills-2025-10-02` header, a delete removes the Skill together with every one of its versions in a single call. That applies through `client.skills`, through `client.beta.skills` on SDK releases that no longer send the header, and through the raw endpoint:

```
DELETE /v1/skills/{skill_id}
```

The protection you remember came from the beta header: with it, deleting a Skill returned a 400 error while any version existed. After migrating, that refusal is gone. Review each delete call, and if your code counted on the error to stop accidental deletions, write a check of your own that runs before the request.